**Q: Could a session write `core.fsmonitor` or `gpg.program` into `.git/config` and get my Claude Code runner's lifecycle hook to execute something?**

For those keys, a self-hosted runner on v2.1.280 or later blocks it. In the `checkout` and `post-session` hooks, `core.fsmonitor` is empty, so git runs no file system monitor program named by a configuration file. The signing programs `gpg.program`, `gpg.openpgp.program`, `gpg.x509.program` and `gpg.ssh.program` are paths the runner sets, never values taken from a configuration file.

Other routes remain: credential helpers and filter drivers named in session-writable files still run with the hook's privileges. Runners before v2.1.280 set none of these protections. Self-hosted environments are in public beta on Team and Enterprise plans.